**Q: What do I put in the URL to say which Plugin to delete? Its name?**

Use its ID. The Delete Plugin endpoint of the Claude Plugins API, `DELETE /v1/organizations/plugins/{plugin_id}`, has a single path parameter called `plugin_id`. It is a string, and you can recognize it by the `plugin_` prefix, as in `plugin_01JyHfbRkZvD1gW7oTqXc3Ne`. With that ID, the request line becomes:

```
DELETE /v1/organizations/plugins/plugin_01JyHfbRkZvD1gW7oTqXc3Ne
```

Double-check the value before sending it, because the call permanently deletes that Plugin and every version it holds. The endpoint is available to Claude Enterprise organizations only, and it deletes only Plugins in a `manual` marketplace.